# Questions and answers: restricting skill and plugin authoring in Claude Desktop on 3P

The keys below belong to the managed configuration of Claude Desktop on third-party (3P), and each defaults to `true`.

**I turned off plugin uploads. Why do users still see Upload plugin?**
In Claude Desktop 19.39161.0 or later, **Upload plugin** and **Create a plugin** are also how users add skills, so `userPluginUploadsEnabled` set to `false` leaves them in the menu. Hiding both takes two keys:

```json
{
  "userPluginUploadsEnabled": false,
  "skillCreationEnabled": false
}
```

**Will plugins that were uploaded last month be removed?**
No. Earlier uploads stay in place, and so do your organization's plugins. The upload key stops new uploads and stops users from creating plugins with Claude.

**What happens to skills when `skillCreationEnabled` is `false`?**
Skills that already exist continue to work. Users can't create or upload skills in the app, and Claude makes no offer to create or update one.

**Which key turns off `/plugin-authoring` in Code sessions?**
The marketplace key does. While `userPluginMarketplacesEnabled` is `false`, which mainly keeps users from adding or using their own marketplaces, that command is off.

**A developer keeps a plugin in a `.claude/skills` folder. Does it load in a Code session?**
It doesn't when `userPluginMarketplacesEnabled` is `false` and the app is Claude Desktop 6.28899.2 or later. The plugin's hooks and MCP servers therefore don't run.

**Are ordinary skills in that folder blocked along with it?**
They aren't. Plain skills in `.claude/skills` folders still load in Code sessions under that setting.